Nobody at Olu's accounting firm reads the feedback that staff leave with the **Good response** and **Bad response** buttons, so he has been asked to take them out of the Claude tab. His fleet runs Claude Desktop on third-party (3P) in a mix of versions.

In Claude Desktop 20.10192.0 or later, the key for this is `rateChatsEnabled`:

```json
{
  "rateChatsEnabled": false
}
```

Order matters. Olu should update the devices first, because an earlier version doesn't recognize the key.

A second route works in any version: setting `otlpDesktopLogLevel` to `off` also removes the rating buttons. It has a wider effect, though, since it stops all of the desktop application's own events from being exported to the firm's OpenTelemetry collector. If Olu wants to keep those events, he should update the fleet and then set `rateChatsEnabled` to `false`.